**Q: Why is `/ip-legal:infringement-triage` pointing me to an interview instead of triaging my problem?**

Most likely your practice profile isn't filled in. The infringement-triage skill in claude-for-legal's ip-legal plugin tells Claude to begin by reading that profile at `~/.claude/plugins/config/claude-for-legal/ip-legal/CLAUDE.md`. If the file still contains `[PLACEHOLDER]`, the instruction is to stop and direct you to `/ip-legal:cold-start-interview`, the interview that writes the profile. The profile is how the plugin tailors posture, jurisdictions and approval chain to your practice. The skill's message for an unconfigured profile puts the interview at 2 minutes and also offers a second choice: say "provisional" to get a run against generic defaults, with the output tagged `[PROVISIONAL]`.